`expires_in_seconds` goes next to `file` in a TypeScript call to `client.files.upload` when a Claude Files API upload should be temporary. The object that comes back reports the expiry time in `expires_at`. The example below, where `client` is an `Anthropic` instance and `toFile` comes from `@anthropic-ai/sdk`, sets the value to 86400 seconds, which is 24 hours after upload.

```typescript
const temporary = await client.files.upload({
  file: await toFile(fs.createReadStream("report.pdf"), undefined, {
    type: "application/pdf",
  }),
  expires_in_seconds: 86400,
});
console.log(`Expires at: ${temporary.expires_at}`);
```